Shared channels, meaning Slack channels shared across workspaces in an Enterprise Grid, are an exception to how far Claude Tag API responses can be trusted. The API, a beta open only to Claude Enterprise organizations, normally combines channel, workspace and Slack default values to show what applies in a channel. In a shared channel, Claude might use only the Slack defaults, which are the organization-wide values set in claude.ai. This can happen whatever the API returns, so the returned `settings` may not describe how Claude actually behaves there.